In the outreach-composer skill of Anthropic's Small Business plugin, the output template shows Message 1, which sends immediately, in full with its subject and body. Messages 2–4 are only summarized, in a table:

```
### Message 1 — sends immediately

Subject: <subject>

<full message body>

### The rest of the sequence

| # | Day | Subject | Angle |
|---|---|---|---|
| 2 | +4 | <subject> | <one line> |
| 3 | +11 | <subject> | <one line> |
| 4 | +21 | <subject> | <one line> |
```

The owner can ask for the full text of those three follow-ups.